**Listing memory stores gives me 20 results. Can I set it to 500 and be done in one call?**

Not 500. On the Claude API's beta List Memory Stores endpoint (`GET /v1/memory_stores`), the page size comes from the optional `limit` query parameter, and it must fall between 1 and 100. You are seeing 20 because that is the default when `limit` is omitted. The value is the maximum number of stores on one page, so the largest request is `limit=100`.

For anything beyond that, fetch further pages: take the `next_page` value from the response and send it as the `page` query parameter, repeating until `next_page` comes back as `null`.